**`session.thread_created` and workflow run membership**

`session.thread_created` determines which threads belong to a workflow run in Claude Managed Agents (beta). A run, the execution of an agent-written program, owns each session thread whose `session.thread_created` event carried that run's `workflow_run_id`. Status events from those threads come through the session's event stream, and each one identifies its thread with `session_thread_id` (Java `sessionThreadId`, PHP `sessionThreadID`, C# and Go `SessionThreadID`).